**Questions and answers: Michael Carpenter of Twilio on understanding and instructing an AI system**

Michael Carpenter is Director of Product on Twilio's Programmable Voice team. He built the Feature Factory, a self-learning development system, with Claude Code, and discussed it in a Q&A with Anthropic.

*What does he do when the AI isn't doing what he wants?*
Carpenter holds that the answer is almost always "communicate better," not "build more." Two cases support his view. Headless sessions, which run without a human in the loop, were wasting money on infrastructure validation until he used a different prompt. Chaos validation needed scope gating, and one sentence in the prompt of the architect subagent supplied it.

*Where should lasting instructions go?*
They go in CLAUDE.md, the Claude Code instruction file that he calls a project's constitution and distinguishes from a README. He suggests imagining the reader as a brilliant colleague being onboarded who forgets everything between sessions. Any instruction left out of the file, he says, will be forgotten tomorrow.

*How does he evaluate Managed Agents?*
He evaluates it from first principles. Having built his own local memory and dreaming systems, Carpenter said he knows what dreaming costs, what memory search latency looks like and what curation rules really matter, so he is not relying on the docs or theory.

*How did he react to Anthropic's announcement?*
He described it as "validation, not revelation," because his team had already mapped the problem space themselves. What surprised him, he said, is that speed comes from taking the time up front to develop deep understanding.